To give a hosted shopping agent the same tool contract that the other two paths in `anthropics/commerce-agents` use, the repository's MCP server publishes each tool with the registry's own description and input schema. Provenance, which product reads record and cart writes are gated on, is scoped to the connection: one connection has one executor and therefore one provenance record. The execution is done by `shopping_agent.executor`, and the server that uses it this way is storefront-mcp-server.